To get a reply from Claude, the Rust chatbot client in the Model Context Protocol (MCP) client tutorial posts its message history to `/v1/messages`, the endpoint of Anthropic's Messages API. The body is JSON, and two headers travel with it: `x-api-key` and `anthropic-version`. The key comes from the `ANTHROPIC_API_KEY` environment variable, which is looked up again for every request. The method that does this work is named `request_model`.

```rust
async fn request_model(&self, messages: &[Message]) -> Result<Vec<Value>> {
    let api_key = std::env::var("ANTHROPIC_API_KEY").context("ANTHROPIC_API_KEY is not set")?;
    // ...
}
```